**Q: Claude Tag answers everywhere except the Slack Connect channel we share with a design agency. Where should I look?**

Start with the guest policy. The `guest_policy` setting normally decides what Claude does while a Slack guest is present, but shared channels are a special case. In a channel shared through Slack Connect or across an Enterprise Grid, the policy's guest restrictions can apply with no guest in the channel at all.

Read the channel with `include_inherited` set to `true` to see which policy applies. If no level sets one, the value is `{"type": "restrict"}`, under which Claude doesn't answer, and that could explain the silence. The Claude Tag API is in beta and limited to Claude Enterprise organizations.